**What does "instant compaction" mean in the Claude Cookbook, and is it always the better choice?**

In the Claude Cookbook's "Session memory compaction" recipe from January 2026, which is written in Python, instant compaction means the session memory is built using background threading. Because the summary is prepared on a background thread, the user has no wait time when the conversation gets compacted. The recipe does not treat it as the only option, though. It presents traditional compaction and instant compaction as two strategies, and one of its stated goals is helping you pick between them according to your use case.